AWS Context is a plugin that appears in the Claude marketplace, at claude.com/marketplace/plugins/aws-context. Its maker is Amazon Web Services, and its marketplace entry is marked "Anthropic verified." The plugin is aimed at coding agents, which it grounds in the knowledge of the organization that uses it.